Nothing is wrong with the project yet, so a fellowship applicant wonders whether a day spent on "what if I get stuck" can be skipped. In the Skill 9 Meta-Framework of the scientific-problem-selection skill in Anthropic's Bio-Research plugin, that day is Phase 8, the Problem Inversion Toolkit (Skill 7), estimated at about 1 day.

The framework agrees that he may not need it now. The phase is preparatory, and its purpose is to leave him with a ready framework when a crisis hits. He reviews three inversion strategies, pre-plans how they apply to his likely obstacles, and writes a Problem Inversion Analysis of 1-2 pages. The deliverables include a planned application of Strategy 1, options identified for Strategy 2, alternative questions brainstormed for Strategy 3, and a quick-reference guide for crisis.